**The MCP Inspector refuses to listen on `0.0.0.0`. Bug?**

It's intentional. The MCP Inspector v2 backend listens on `127.0.0.1` by default and rejects a bind to every interface, whether written `0.0.0.0`, `::` or an equivalent spelling, unless you opt in:

```
DANGEROUSLY_BIND_ALL_INTERFACES=true
```

You may not need the opt-in. Binding a single specific address is permitted without it, on the reasoning that one address is one deliberate exposure, whereas a wildcard opens all interfaces at once. Either way, anyone who can load the Inspector's page can read its API token from the HTML, and a non-loopback bind must never be paired with `DANGEROUSLY_OMIT_AUTH`.